**A replica that won't start after adding a grace period**

When a Claude apps gateway replica refuses to start right after you configure a readiness grace period for Postgres failovers, check its version. Gateway servers running Claude Code earlier than v2.1.282 won't boot with that key present in their configuration. The safe order is to bring all replicas to v2.1.282 or later, and only then introduce `store.readiness_grace_seconds`.